An illustrator has been offered an English edition of her comic but fears that AI involvement will flatten her characters. She wants to hear from an artist who has been through it.

Manga artist Yajima, quoted in Anthropic's case study of the Claude-using manga startup Orange, said: "I'm comfortable with Orange's localization process. While AI plays a role, professionals polish the dialogue and capture the characters' nuances." Yajima credited the care that translators, typesetters and others put into staying true to the story's original intent and world-building, and added, "I'm genuinely happy with how the English versions turn out." Yajima also hoped to see the manga translated "into not just English but as many languages as possible, so readers worldwide can enjoy it." The comfort Yajima described rests on professionals finishing the work.